After trimming dependencies hard, an embedded-tools engineer finds that the calls for uploading from a file and downloading to a file have vanished from her Claude client. She had turned off every default in Anthropic's Rust SDK, the `anthropic` crate (public beta), and plugged in her own HTTP client through the `transport` module.

Those methods belong to the `rt-tokio` Cargo feature. It provides timeouts and retry delays through tokio's timer, along with the methods that upload from or download to a file. Most projects never name it, because the `reqwest` feature enables it, and each TLS feature, including the default `rustls`, enables `reqwest`. Her build dropped that whole chain, so she asks for the feature directly:

```sh
cargo add anthropic --no-default-features --features rt-tokio
```